Two different symptoms in Claude Code can share a cause. In one, a plugin such as `deploy-kit` installs but then fails to load, because the dependency from another marketplace that its `plugin.json` declares was left out. In the other, where the marketplace entry declares the dependency, `claude plugin install` refuses with a message that the dependency's marketplace "is not in the allowlist" and names the field to set. Both occur when the user doesn't already have the dependency enabled at the same scope and its marketplace is missing from `allowCrossMarketplaceDependenciesOn` in the root marketplace, the one hosting `deploy-kit`.